**Is there one place to see what Claude Tag is up to across our whole organization? I'm an Admin and can't find it.**

There is, but your role may be the reason you can't reach it. Claude Tag, which is Claude working in your team's Slack channels, has an Activity page under Claude Tag in Organization settings. That page opens for Owners, and the built-in Admin role does not get access to it.

Once an Owner opens it, the Activity page gives an organization-wide view of three things: scheduled work, memory files, and an hourly export of the network calls Claude Tag made through Agent Proxy. If you need any of those and hold only the Admin role, ask an Owner to pull them.